Two nested variants describe the skills of a Managed Agents agent when it is read with Anthropic's Terraform provider: one is named `anthropic` and the other is named `custom`. Neither can be set in configuration, since both are read-only. They make up the nested schema of the `skills` list that the `anthropic_beta_agent` data source returns.